Nobody on Kwame's accounting-software team recalls telling their reconciliation agent how hard to think, and he wonders whether the setting is simply empty. The `anthropic_beta_agent` data source in the Anthropic Terraform provider (public beta) reads a Claude Managed Agents agent, and its `model.effort` attribute describes how hard Claude works on each inference call. The level is one of `low`, `medium`, `high`, `xhigh` or `max`, and each appears as a nested attribute rather than a plain string.

```hcl
data "anthropic_beta_agent" "reconcile" {
  agent_id = var.agent_id
}

output "effort" {
  value = data.anthropic_beta_agent.reconcile.model.effort
}
```

The setting will not be empty. It is always present, because an effort that was not supplied is resolved to the per-model default at save time.